**I always assumed a system card was nothing but test results. If I want to read what Anthropic decided about deploying Claude Fable 5.1 and Claude Mythos 5.1, do I need some other document?**

The system card is the right place for that too. For Claude Fable 5.1 and Claude Mythos 5.1, it holds two kinds of content: the safety evaluations, and the deployment decisions made for the two models. One document covers both models, at https://www.anthropic.com/claude-fable-5-1-mythos-5-1-system-card.

Some background helps when you read it. Claude Mythos 5.1, released on September 1, 2026, is Claude Fable 5.1 for verified organizations: the same model, offered only to organizations that one of Anthropic's verification programs has verified.